An operations engineer at a ticketing marketplace reruns Terraform for the Google Cloud bucket connected to Anthropic. The plan says that a grant "is tainted, so must be replaced." Her habit is to type `yes` and let Terraform rebuild things.

For customer-owned storage in Enterprise Frontier Safeguards (in beta), where a workspace's Sealed Safety Data sits in your own Cloud Storage bucket, don't apply that plan. Changing what the setup file created can lose data or end Anthropic's access to the bucket. Instead, look in Google Cloud to see whether the grant exists, and then take one of two paths:

* If the grant is in Google Cloud, run `terraform untaint` with the grant's address.
* If the grant isn't there, run `terraform state rm` with its address, and apply again.

Also avoid running `terraform taint` or `terraform apply -replace=...` on a grant yourself.